A volunteer who maintains a book club's website has a video panel ready, but he is unsure which details to hand over when a member enters the monthly call. This month's call also has a password.

The Zoom plugin, in Anthropic's knowledge-work-plugins repository, shows two examples for Component View, the Zoom Meeting SDK mode that embeds a meeting in one element of a web page. In its Embed Meetings quick start, `client.join()` takes four values: `sdkKey`, `signature`, `meetingNumber` and `userName`. The fuller example adds `password` and `userEmail`:

```javascript
await client.join({
  sdkKey: SDK_KEY,
  signature: signature,
  meetingNumber: '123456789',
  password: 'password',
  userName: 'John Doe',
  userEmail: 'john@example.com'
});
```

Since his call has a password, the fuller form is the one to follow. Here `client` is the object returned by `ZoomMtgEmbedded.createClient()`.